Porting a parking-garage report generator from Python to Go, a developer reaches the line that lifts the per-run spending limit, `budget=None`, and cannot guess the equivalent.

That line clears the budget on a Managed Agents deployment (beta), the cap copied onto each session the deployment starts. In JSON it is `"budget": null`, and each SDK spells the null differently:

| Tool | Form |
| --- | --- |
| Go | `Budget: param.NullStruct[anthropic.BetaManagedAgentsBudgetLimitParam]()` |
| Python | `budget=None` |
| TypeScript | `budget: null` |
| Ruby | `budget: nil` |
| C# | `Budget = null` |
| Java | `.budget(Optional.empty())` |
| Rust | `.budget(Nullable::Null)` |
| PHP | `requestOptions: ['extraBodyParams' => ['budget' => null]]` |
| CLI | `--budget null` |

A deployment's cleared budget can be set again later. The same forms also remove a single session's budget, but that removal is one-way, so the ported code should send the null to the deployment and not to a session.